Which credential stays on the server, and where does token signing happen, in a Zoom Cobrowse integration? The SDK Secret remains server-side, the SDK Key is the one used for SDK token context, and the JWT (JSON Web Token) gets signed nowhere but the backend. These three rules appear under the step "Confirm JWT Claims" in the Zoom plugin's Cobrowse 5-Minute Preflight Runbook.